`comps-analysis`, a skill in the Model Builder plugin for Claude, builds comparable company analyses (comps) in Excel or spreadsheet format. The plugin's marketplace listing describes these analyses as "institutional-grade" and says that they contain operating metrics, valuation multiples and statistical benchmarking. Public company valuation is one of the uses that the listing names for the skill.